The recall recount is Anthropic's test of whether training exposure to the public SWE-bench Pro benchmark shaped its Claude cost comparisons. A model judge flagged problems with strong signs of recall, meaning task content reproduced from training. Anthropic dropped those problems and recounted its caching, model, effort, upgrade and re-run results. Every comparison kept its direction and every tie held. Score gaps shifted by under 2 points, and cost ratios by at most 11% of their value. Recall could still have an effect, since models might have seen the unflagged problems too.